**Command to launch the MCP Inspector (Python SDK)?**

The server file is `mcp_server.py`. What do I run, and is there any setup first?

**Answer:** There are two steps. Activate the project's Python environment first; the exact activation command depends on the project, so check its README. After that, pass your server file to `mcp dev`:

```bash
mcp dev mcp_server.py
```

If your server lives in a file with a different name, use that name in place of `mcp_server.py`. The command opens up the MCP Inspector, the browser-based testing tool included with the Python MCP SDK. It now starts version 2 of the inspector, so Node.js 22.19 or later has to be available too.